The Spend Limits API, which sets and reads per-member spend limits and handles members' requests for higher ones, is restricted by organization type. Only organizations on a Claude Enterprise plan can use it. Claude Platform organizations, also called Claude Console organizations, do not have access, so being on a Claude Enterprise plan is the first prerequisite to check before writing an integration.